**How to build the Tier Design section of a math differentiation plan**

These steps follow the math reference of the `k12-lesson-differentiation` skill in anthropics/k12-teacher-skills, which instructs Claude on writing the teacher plan.

1. **Use one table.** Tier Design is a single `table` block, never three stacks of labeled paragraphs. Its columns are Below (Group A), At (Group B) and Above (Group C).

2. **Fill in Grounded in.** Below cites the prerequisite, Above cites the forward standard, and At is marked "—".

3. **Fill in Scaffolds / extension.** Write fragments of at most 25 words per cell.

4. **Fill in Conferring move.** Give one specific prompt for each tier.

5. **Leave Worksheet tasks until last.** Read each tier's final worksheet from top to bottom and name every printed task in order, in at most 40 words per cell. The list includes numbered problems with their printed scaffolds, tier-only add-ons by their printed heading, the exit ticket, the "If you finish early" anchor task and the Reflect prompt. The problem portion can look like this:

```
P1 (tape diagram + frame), P2 (frame), P3
```

   Nothing unprinted may be named, which rules out "on request" supports and any planned organizer that the worksheet dropped. One tier's cell is never copied into another. Items are listed, not restated; the reference identifies a Worksheet tasks line that repeats worksheet content as the most common cause of running over length.

6. **Add the misconception watch below the table.** It is one note-style `callout` that pairs an error pattern with a teacher prompt, using at most 2 sentences for each tier that needs one. It is never tucked inside the table or a paragraph.